Browser usage of the Anthropic TypeScript SDK, the `@anthropic-ai/sdk` library for the Claude API, is switched off unless a developer changes the default. The purpose of that default is to avoid exposing your API credentials. This sets web browsers apart from supported runtimes such as Cloudflare Workers, Bun 1.0 or later and non-EOL versions of Node.js from 20 LTS onward.